`docs:write:import` and `docs:read:export` are the two granular scopes for the documented Zoom Docs MCP (Model Context Protocol) tools. The first lets a client create a new file by import, and the second lets it read file content in Markdown format. The Zoom plugin's `zoom-mcp` skill attributes both scopes to the official docs page for Zoom Docs MCP.